**How to start a morning-plant-pulse run**

These are the opening steps that the `morning-plant-pulse` skill, part of the Claude for Manufacturing plugin, gives Claude for the overnight production report.

1. Locate the plant setup. Stay in the task's own folder and never `cd` into the plugin. Run:

```
python3 -I <this skill's folder>/../../shared/scripts/plant_setup.py find
```

Carry out its `setup_page_first` step, then read the profile at `profile_path` and any rate at `rates_path`.

2. Run the compute engine. It ships with the skill and performs both the join and the report calculation, so every run arrives at the same numbers in the same way.

```
python3 -I <this skill's folder>/scripts/pulse_compute.py --exports <export folder> \
  --out pulse-output [--day YYYY-MM-DD] [--profile <profile_path>] [--rates <rates_path>]
```

Should code execution be unavailable, or should the engine exit non-zero, do the two steps through the `data-consolidate` and `daily-production-report` skills and say which happened. Never mix the two.

3. Use the three output files. `figures.csv` has one row per number with its filter. `pulse_model.json` holds everything the page shows, already computed. `day_records.json` holds one day record per covered day. Build the page from `pulse_model.json`, quote `figures.csv`, and do not recompute, retype or round any number the engine supplied. The wording, which exceptions are significant, the reschedule move and the publish remain Claude's judgment.

4. Put safety first. Copy the engine's `safety:` lines word for word, without the prefix, to the top of both the reply and the page on every run, even when a check fails. A machine seen seized, down or under repair only through a CMMS (maintenance system) connector gets an added line in the same form. If the engine printed no such lines, name each machine whose records say so and write: "Follow your plant's lockout procedure before anyone works on a machine. This is not a safety assessment, and a machine this report does not name is not cleared."